A new infrastructure hire, Lucia, is asked to write the configuration for the company's Claude Code sign-in service and opens an empty editor. She can start from a template instead. The Claude apps gateway bundle at `examples/gateway/aws` in the `anthropics/claude-code` GitHub repository includes `gateway.yaml.example`, the configuration template, with the optional keys included but commented out.

She copies it to the name that the build uses:

```bash
cp gateway.yaml.example gateway.yaml
```

Lucia then replaces every `REPLACE_ME` placeholder before building. The order matters because the bundle's `Dockerfile` copies the filled-in `gateway.yaml` into the runtime image. The bundle is a working example for customer-managed infrastructure rather than a supported production deployment, and it should be reviewed and adapted first.